When the server certificate of a manually provisioned MCP tunnel nears expiry, the work is to sign a replacement on your side. For Claude Platform MCP tunnels (research preview) deployed with Docker Compose and no programmatic access, you issue that replacement with the CA you already have, so the CA registered in the Claude Console doesn't change. What gets replaced is the server certificate file, `data/tls.crt`.